Dock staff at a ferry company want an activity line each time the timetable agent calls one of the company's own functions, showing which function it wanted and with what values. The developer had considered parsing this out of the agent's prose.

That parsing is unnecessary on Claude Managed Agents. When the agent invokes a custom tool, meaning one implemented in the developer's code, the stream delivers an `agent.custom_tool_use` event. The tool's name is in `event.name` and its arguments are in `event.input`, which Python can serialize with `json.dumps(event.input)`.

```python
import json

with client.beta.sessions.events.stream(session_id=session.id) as stream:
    for event in stream:
        if event.type == "agent.custom_tool_use":
            print(f"\nCustom tool call: {event.name}")
            print(f"Input: {json.dumps(event.input)}")
```

These two fields describe the request and are also what a dispatcher would pass to the function. Whether the client actually runs the tool is decided by the event's `evaluated_permission` field.